# How to load plugins with the TypeScript Agent SDK

These steps add plugins to an agent session in the TypeScript Claude Agent SDK and confirm that they loaded. A plugin is a directory of custom functionality that extends Claude Code.

**1. Find each plugin's root directory.** The root is the parent of `skills/`, `agents/`, `hooks/`, `commands/`, or `.claude-plugin/`. The path you give the SDK should point at this parent and not at one of the folders inside it.

**2. Choose a path style.** A relative path such as `"./plugins/my-plugin"` is resolved relative to the `cwd` option. An absolute path such as `"/home/user/plugins/my-plugin"` is a full file system path. One list can contain both styles.

**3. Pass the plugins to `query()` and iterate over the messages.**

```typescript
import { query } from "@anthropic-ai/claude-agent-sdk";

for await (const message of query({
  prompt: "Hello",
  options: {
    plugins: [
      { type: "local", path: "./my-plugin" },
      { type: "local", path: "/absolute/path/to/another-plugin" }
    ]
  }
})) {
  if (message.type === "system" && message.subtype === "init") {
    console.log("Plugins:", message.plugins);
    console.log("Skills:", message.skills);
    console.log("Commands:", message.slash_commands);
  }
}
```

**4. Read the system initialization message.** Plugins that load successfully appear in this message, which the `if` statement identifies by its type `"system"` and subtype `"init"`. The `message.plugins` field lists each loaded plugin with a name and a path, for example `{ name: "my-plugin", path: "/absolute/path/to/my-plugin" }`. The `message.skills` and `message.slash_commands` fields show the skills and commands available in the session.